When each session of a self-hosted Claude Managed Agents environment (beta) gets its own sandbox, that sandbox needs an entrypoint that serves the one claimed session and then stops. The `ant` CLI supplies this behavior in `ant beta:worker run`, which exits after handling its session and does not move on to another work item. A sandbox's entrypoint can invoke it with a working directory that already exists:

```bash
ant beta:worker run --workdir /workspace
```